**Attach file** is the option that adds an attachment to a prompt in the Claude Code VS Code extension. You reach it by clicking the **+** button in the prompt box, the input area at the bottom of the chat panel. Images have an additional route: you can paste one straight into the prompt box.